Five million input tokens and 500,000 output tokens per minute is the most that a customer can request without additional approval from Anthropic, starting from a default of 2 million input tokens per minute. Those figures are the TPM quotas of Claude in Amazon Bedrock. When the constraint is the number of requests and not tokens, the limit is the requests-per-minute (RPM) one that AWS enforces, and AWS Support adjusts it.